**New here. Why does MCP have two kinds of groups instead of calling everything a working group?**

A single concept was considered and turned down in SEP-1302, the Model Context Protocol (MCP) governance proposal created on 2025-08-05. Both the CWG community and the Steering group had felt recurring tension over whether a given group was really a working group and how maintainership would work for it. The SEP answered by keeping two types. Interest Groups are explicitly oriented toward discussion, and maintainer involvement in them is optional. That gives people a place to talk problems through without the formal expectation of deliverables that a well-defined Working Group carries, such as SEPs or community-owned implementations. The SEP has Final status and records the design as accepted.